**One key, several policy sources**

Hannah manages laptops for an engineering consultancy that delivers Claude settings from several managed sources. Two of them contain the MCP lists `allowedMcpServers` and `deniedMcpServers`, a third holds unrelated settings, and a Claude apps gateway policy also carries the lists. She wants the Claude desktop app to check user-added servers more widely and is tempted to paste the change everywhere.

The key is `desktopMcpServersListScope`, a managed setting that needs Claude Desktop v6.28899.2 or later. It goes in each source that contains the lists, with the same value in each, apart from a Claude apps gateway policy. It goes nowhere else.

Hannah therefore adds the identical line to the two sources that hold the lists:

```json
{
  "desktopMcpServersListScope": "all"
}
```

She leaves it out of the gateway policy and out of the source that has no lists.